**Can I give everyone on my team our shared dev VM as a ready-made SSH connection in Claude Desktop? And will that be the only machine they can use?**

You can provide the connection by adding an entry to the `sshConfigs` key in Claude Code's managed settings on each user's computer:

```json
{
  "sshConfigs": [
    {
      "id": "shared-dev-vm",
      "name": "Shared Dev VM",
      "sshHost": "dev.example.com"
    }
  ]
}
```

It won't be the only machine available to them. Users can add `sshConfigs` entries of their own in `~/.claude/settings.json`. To limit which hosts Claude Desktop connects to, deploy the `sshHostAllowlist` key as well. These steps are for users who sign in to Desktop with a Claude account.